The Salesforce MCP Server serves knowledge workers in several ways, according to its listing in the Claude marketplace. They ask about pipeline, summarize cases, create campaigns and draft updates. They also reason across accounts, opportunities and more. The listing states that this work is grounded in real Salesforce data.